**Does the model need to know a tool is secretly backed by MCP?**

*I assumed there'd be special MCP events to handle, and that the worker relays everything it sees.*

Neither assumption holds. In Claude Managed Agents (beta), the model calls a wrapped MCP tool the way it calls any other custom tool, which is a tool your own code runs. The exchange uses the ordinary custom tool events:

1. The agent emits `agent.custom_tool_use`.
2. Inside your self-hosted sandbox, the worker forwards the call over its open MCP session to the server on your network, but only if the call is allowed.
3. The worker posts the server's response as `user.custom_tool_result`.

Because wrapped tools default to `always_allow`, set a `permission_policy` on each one to control what step 2 lets through.